**The `principal_groups` table**

From gateway v2.1.317, the Claude apps gateway maintains a `principal_groups` table. It records the identity provider (IdP) groups found in each principal's tokens, organized by UTC day, where a principal is a developer using the gateway. The table contains PII. Each row is retained for `admin.identity_retention_days`, default 90, counted from the row's own day. That differs from `principal_emails`, which uses the same setting but counts from the principal's last activity.